**Replacing `computer_20251124` and `computer_20250124`**

`computer_20251124` and `computer_20250124` are versions of the computer use tool. When a Claude model rejects one with a 400 error, and that model supports the computer use toolset, swap the type for `computer_toolset_20260801`. The swap is only the first step, since migrating from `computer_20251124` involves other changes as well. The second route is to send the earlier tool version listed for the model and platform in use, provided one exists.